Image cost estimation on Claude multiplies the count of visual tokens (28×28-pixel patches) by the model's per-token input price. Claude Haiku 4.5, a standard-tier model at $1 USD per million input tokens, processes 1,000 images of 1000x1000 px for about $1.30 USD. Claude Opus 5.6, a high-resolution-tier model at $4 USD per million, handles the same set for about $5.18 USD, and 1,000 images of 3840x2160 px for about $19.14 USD.